**Q: I connect my MCP client to `claude mcp serve`, and long commands that print nothing get killed by the client's idle timeout. Any fix?**

Update to a build that includes Claude Code 2.1.271. That release, from September 14, 2026, improved `claude mcp serve` so that a running tool call sent a progress update every 30 seconds.

The updates had two purposes. Clients could show that the call was still running, and idle timeouts no longer aborted a long command just because it produced no output. The progress messages came from `claude mcp serve` itself, so the command did not have to print anything for them to be sent. Confirm your installed version with `claude --version`.